`/ip-legal:clearance` and `/ip-legal:fto-triage` are two commands in the ip-legal plugin of Claude for Legal, Anthropic's repository at anthropics/claude-for-legal. The clearance command makes a first pass at trademark clearance, consisting of a knockout check plus a look at similar marks. The fto-triage command performs freedom-to-operate (FTO) triage, and it is described explicitly as not being an FTO opinion. Like every output from these plugins, the results of both commands are drafts for attorney review.